Amar Goel, CEO of Bito, said that integrating Claude in Bito Wingman, the company's coding agent, "was seamless due to Anthropic's well-structured API and documentation." He also credited Claude's extended context window, the amount of material the model can take in at once, with letting both Wingman and Bito's AI Code Review Agent analyze entire code files and complex pull request diffs and return detailed suggestions and architectural insights.